The initiating-coverage report template in Anthropic's anthropics/financial-services repository shapes each thesis pillar, a titled argument in the investment thesis, as an opening sentence with a key statistic followed by three paragraphs. The first quantifies the market opportunity: current market size, growth drivers and the company's positioning. The second explains why the company will capture share: competitive advantages, go-to-market strategy and early traction or proof points. The third covers financial impact: revenue opportunity, margin profile and timeline.